Wiping the stored copy of a setup token from your cluster leaves the token itself valid. For a Claude Enterprise MCP tunnel deployed with Helm, cleanup of the stored copy comes first, and an Owner's revocation on the tunnel's page must still follow. On Docker Compose, this step doesn't apply and you go directly to revocation. The stored copy on Helm is the Secret named `tunnel-setup`, and this command deletes it (swap `mcp-tunnel` for the install's own name when it differs):

```bash
kubectl -n mcp-tunnel delete secret tunnel-setup
```